**We're on Claude Platform on AWS. Do I set workspace rate limits with the same api.anthropic.com URL and Bearer key as everyone else?**

No. On Claude Platform on AWS, Set Workspace Rate Limits (beta organization API) uses a regional AWS host and SigV4 request signing with AWS credentials instead of a Bearer API key:

```bash
curl https://aws-external-anthropic.$AWS_REGION.api.aws/v1/organizations/workspaces/$WORKSPACE_ID/rate_limits/$RATE_LIMIT_ID \
    -H 'Content-Type: application/json' \
    -H 'anthropic-version: 2026-10-21' \
    --aws-sigv4 "aws:amz:$AWS_REGION:aws-external-anthropic" \
    --user "$AWS_ACCESS_KEY_ID:$AWS_SECRET_ACCESS_KEY" \
    -H "x-amz-security-token: $AWS_SESSION_TOKEN" \
    -H "anthropic-workspace-id: $ANTHROPIC_AWS_WORKSPACE_ID" \
    -d '{"limits": [{"type": "fast_itpmca", "value": 0}]}'
```

Here `--aws-sigv4` names the region and service, while `--user` supplies the access key ID and secret. Two extra headers appear: `x-amz-security-token` with the session token and `anthropic-workspace-id` with `$ANTHROPIC_AWS_WORKSPACE_ID`.